**Q: Our Claude Code plugins live in our own npm registry, and we want everyone on one exact version. Also, the marketplace's git step times out on our slow network. What are our options?**

Claude Code 2.1.51 (February 24, 2026) covered both needs. For plugins installed from npm sources, it added support for custom npm registries and for pinning a specific version, so a plugin could come from your registry at the release you choose.

On the timeout, the same release raised the plugin marketplace's default git timeout from 30s to 120s. It also introduced a variable for configuring that limit:

```
CLAUDE_CODE_PLUGIN_GIT_TIMEOUT_MS
```

If your timeouts happened around the 30-second mark, check whether you are on a version older than 2.1.51. If 120 seconds is still too short, change it with the variable.